**Q: If I let Claude use my personal connectors for a task in a team channel, can a coworker jump into the thread and get at my stuff through them?**

No. Claude Tag uses your personal connectors in a channel only for your own tasks, and only after you allow it. That work runs with your permissions and is recorded under your name.

When a coworker makes a request to Claude in your task's thread, the request runs with the channel's own access, not with your connectors. If the channel has no access to a tool that you connected personally, your coworker's request doesn't gain that access by being posted in your thread.